`oauth.authorizationServer` is required in a Claude Desktop on 3P `managedMcpServers` entry whose `oauth.mode` is `hosted`, the Anthropic-hosted client identity that requires Claude.ai sign-in. It is a JSON array holding the exact issuer string or strings that the MCP server's authorization server advertises. Anthropic signs the identity only for the issuers in this array.

```json
"oauth": {
  "mode": "hosted",
  "authorizationServer": ["https://auth.example.com"]
}
```